**Q: Accessibility checks with Claude's Design plugin: possible? Any standard mentioned?**

Accessibility audits are a listed use of Design, a plugin in the Claude Marketplace on claude.com. Under the heading "Accessibility Audit", its listing offers this example prompt:

"Audit this page design for WCAG 2.1 AA compliance issues"

The standard named in that example is WCAG 2.1 AA, meaning version 2.1 of the Web Content Accessibility Guidelines at the AA level. In the sample, the thing being audited is a page design, and the request is to find compliance issues in it.